**Topping up an agent's allowance halfway through**

An application on Claude Platform notices that a running agent is low on its loop-wide token allowance and raises the amount mid-task. The price of that edit is the prompt cache, which the change invalidates. The same application also shouldn't rely on the allowance to keep a time promise, since a token count restrains elapsed seconds only indirectly. Both points describe the task budget, the single allowance that the model sees counting down across every request in the loop.